**`status` on a session thread (Amazon Bedrock)**

`status` is the field of a session thread object that reports the thread's current execution status in the beta Claude Managed Agents API on Amazon Bedrock. Its type is `BetaManagedAgentsSessionThreadStatus`, which allows four string values:

- `"running"`
- `"idle"`
- `"rescheduling"`
- `"terminated"`

A session thread is an execution thread within a session, and each thread object carries its own `status`.